# Access Transparency as a slice of the Activity Feed

Access Transparency has no endpoint of its own. When it is enabled for an organization, each view of covered content by Anthropic personnel becomes an activity of type `anthropic_access` in the Compliance API Activity Feed. Isolating these events is a matter of filtering: a GET request to `https://api.anthropic.com/v1/compliance/activities` with the query parameter `activity_types[]=anthropic_access` returns only them.

```bash
curl --fail-with-body -sS -G \
  "https://api.anthropic.com/v1/compliance/activities" \
  --data-urlencode "activity_types[]=anthropic_access" \
  --data-urlencode "limit=50" \
  -H "x-api-key: $ANTHROPIC_COMPLIANCE_ACCESS_KEY" \
  -H "anthropic-version: 2026-10-21"
```

Here `-G` and the two `--data-urlencode` options build the query, `limit=50` caps the result at 50 events, and a Compliance Access Key travels in the `x-api-key` header.

Code that already walks the Activity Feed can be reused as it stands. The response envelope has the usual `has_more`, `first_id` and `last_id` fields, pagination is shared with the rest of the feed, and so are the date-range filters `created_at.gte` and `created_at.lt`. The activities themselves hold the standard Activity fields plus a set specific to access.

Among those specific fields, three describe the view. `accessor_department` names the Anthropic team, such as `Safeguards`. `reason_code` states the purpose, such as `safety_review`. `accessed_at` gives the moment of access. Attribution stops at the team: individual employee identity is not disclosed, and `actor` has the same value on every event, `{ "type": "anthropic_actor", "email_address": null }`.